# Planning memo: scoping context compaction for a travel-planning assistant

**To:** engineering lead
**Re:** work required on our Claude API integration

**Why spend time on this.** Trip-planning chats run for dozens of turns. Response quality degrades as a conversation grows, so we want a small active context, and compaction provides one by putting a summary in place of older turns.

**Requirement.** The assistant runs on a model with preserved thinking and sends thinking blocks back. The latest turns hold the itinerary under discussion and must stay verbatim, ideally with their thinking.

**What we would have to write.**

1. *Compaction at a token threshold (beta).* The base cost is one parameter on the requests we already send, and the API compacts when input tokens reach our trigger. To keep the latest turns, we would pause after compaction and reinsert them. Their thinking would not be retained.
2. *Compaction on demand (beta).* We write a loop that requests the summary from the API and swaps it into the history. Recent turns can be kept word for word.
3. *A summarizer of our own.* We write the summarization call, its prompt and the history rewrite. It can keep recent turns verbatim, but not their thinking.

**Assessment.** Verbatim turns don't separate the options, because all three support them. Thinking does. On models with preserved thinking, compaction on demand is the only approach under which kept turns hold on to their thinking, and that holds only under specific conditions.

**Proposal.** Build option 2. Add a task to confirm that our loop meets the conditions for preserved thinking before we depend on it. If we later decide that the thinking in kept turns can go, option 1 needs less code for the summary itself.